**Get Environment on Google Cloud (Anthropic managed)**

On Google Cloud (Anthropic managed), the Claude API's beta Get Environment endpoint is reached through `claude.googleapis.com`. The URL path includes the Google Cloud project, the location `global` and the workspace ID, followed by `/invoke` and the usual environment route. The bearer token comes from a gcloud command.

```bash
curl https://claude.googleapis.com/v1/projects/$ANTHROPIC_GOOGLE_CLOUD_PROJECT/locations/global/workspaces/$ANTHROPIC_GOOGLE_CLOUD_WORKSPACE_ID/invoke/v1/environments/$ENVIRONMENT_ID \
    -H 'anthropic-version: 2026-10-21' \
    -H 'anthropic-beta: managed-agents-2026-04-01' \
    -H "Authorization: Bearer $(gcloud auth application-default print-access-token)"
```